A team lead named Marcus is sketching how his group could let Claude Code reach the outside services they depend on. A colleague asks him what exactly gets plugged in, and whether such a connection only offers actions to run or something more.

The answer is the Model Context Protocol (MCP). It lets Claude Code connect to external services through MCP servers. Claude Code's built-in MCP client connects to a server, and the server in turn calls the outside service. Each server can provide three kinds of things: tools, prompts, and resources. All three extend what Claude can do. Claude Code can connect to more than one server, so Marcus can plan for two servers that each front a different service and each bring their own tools, prompts, and resources.